Isolating the tokens that ran on Priority Tier means narrowing a usage report to one service tier, since the cost report carries no Priority Tier costs at all. Filtering on the value `priority` does this, and grouping by `service_tier` is the alternative. Here is the filtered form, authenticated with an Admin API key:

```bash
curl "https://api.anthropic.com/v1/organizations/usage_report/messages?\
starting_at=2025-01-15T00:00:00Z&\
ending_at=2025-01-15T23:59:59Z&\
service_tiers[]=priority&\
bucket_width=1h" \
  -H "anthropic-version: 2026-10-21" \
  -H "x-api-key: $ANTHROPIC_ADMIN_KEY"
```

The endpoint called is the usage half of Claude Platform's legacy Usage and Cost API, supported for Claude Console organizations.